Someone who wants to give Claude a task in the same channels and threads where their team already works, using an ordinary message of the kind they would send a coworker, is describing Claude Tag. The interaction follows the pattern of messaging a teammate: the person writes to Claude in the channel or thread. This depends on Claude Tag having been installed in the team's workspace and on the person having access to it.